The `continuation` helper prepares a refused response so that a fallback model can extend it under fallback credit, the Claude Messages API beta `fallback-credit-2026-07-01`. It is used when `fallback_has_prefill_claim` is `true`. In Python:

```python
def continuation(content: list[BetaContentBlock]) -> BetaMessageParam:
    blocks = [block for block in content if block.type != "tool_use"]
    if blocks and blocks[-1].type == "text":
        blocks[-1] = blocks[-1].model_copy(update={"text": blocks[-1].text.rstrip()})
    return {"role": "assistant", "content": blocks}
```

It first removes tool calls that have no result, then trims whitespace from the end of a final `text` block, and returns one assistant message.